**When Claude declines a structured outputs request**

Sending a JSON schema to the Claude API does not oblige Claude to answer, and it can decline. An app then has no finished JSON to act on, and the right move is to route the request to a person. That differs from a reply cut off at the token limit, which calls for a retry with a higher limit. The app tells the cases apart by reading `stop_reason` in the response, where a declined request shows the value `refusal`.